**Q: First time rolling this out. How do I produce the file that our device management tool pushes so Claude Desktop on 3P uses the Claude API?**

You build it inside Claude Desktop on an evaluation device:

1. Open the in-app configuration window at **Developer > Configure Third-Party Inference…**.
2. In the **Connection** section, set **Inference provider** to **Claude API**.
3. Set **Credential kind** to match your authentication approach: **Interactive sign-in**, **Static API key**, or **Helper script**.
4. Click **Export**. You get a `.mobileconfig` file for macOS or a `.reg` file for Windows.

Deploy the exported file with MDM. With this provider, inference traffic goes to Anthropic's API endpoints and doesn't stay within your cloud provider.